`enforcement.admin_access` is the value to inspect before the first write to an IP allowlist through the Claude Admin API (beta). It comes back from `GET /v1/organizations/ip_allowlist` while the allowlist is on, for example as `{ "type": "any_address" }`, and it is used to check that there is a way back in if a write goes wrong. Resending an old list is not always a full repair, because a removed range that is over the allowlist limits can't be added back.